**Optional context for a theory-of-change diagram in Claude**

Claude accepts optional context when it draws a theory of change, a program's causal chain from inputs to impact, in chat. A user can paste a formal logic model or a paragraph from a grant narrative, and Claude then builds the chain from that framing rather than from a generic one. Neither text is required. Starting with a vague description has a benefit of its own, since it often surfaces assumptions that the user didn't realize they were making.